A send history is never to be reconstructed: when no stored block and no pasted table exist, the instruction to Claude is to ask the buyer which suppliers received what, and on which dates. The fallback is the tracking table, printed in the output of each run, saved or unsaved. Should a write to the Open work page fail, a one-line notice gives the reason and asks the buyer to paste the table back next time, with no claim that the event is being tracked. These rules come from the Claude for Manufacturing plugin's supplier-quote-request skill.